**Detecting a model switch in a `claude -p` run**

An error or a flagged message can cause the main conversation in Claude Code to switch from one model to another. A script that reads the results of `claude -p --output-format json` gained a way to see this on January 5, 2027, with version 2.1.359. The JSON began naming the two models involved and why the change happened, in a field called `model_fallbacks`.